# Responses That Stop Early in the Anthropic Java SDK

A response from the Claude API can end before the work is finished, and two December 2026 releases of the Anthropic Java SDK (anthropic-sdk-java) changed how Java code detects and handles that case.

**Resumption.** Version 3.27.0, released 2026-12-22, added support for resumption, which means continuing a response that stopped at a limit. It is a beta feature with two requirements: the request sends the `resumption-2026-10-08` beta, and it enables `resumption`. The same release added server timeouts, where `server_timeout_minutes` sets how long the server works on a request.

**Client and thread support.** Version 3.27.0 also introduced `BetaAutoResumeInterceptor`, a client-side class that resumes a turn that stops early. In threads, the release added the ability to resume a turn from its token.

**A new stop reason.** One day earlier, version 3.26.0 (2026-12-21) added the `schema_enforcement_failed` stop reason, together with the models `claude-opus-5-6` and `claude-sonnet-5-6` and thinking titles (beta). Version 3.27.0 then added `schema_enforcement_failed` to the beta `stop_details` types.

**The union type.** In the beta types of 3.27.0, `stop_details` became a union, a type whose value is one of several variants. Calling `stopDetails()` on a beta message began returning `BetaStopDetails`. Code therefore has to check the type before it reads a refusal's fields, since a refusal is only one of the possible variants.

The change has a consequence for dependencies. Any library that was built against a version earlier than 3.27.0 and reads `stopDetails()` on a beta message has to be rebuilt, because otherwise it can throw `ClassCastException`.